Pre-built Agent Skills are Skills that Anthropic itself provides for common document tasks. They cover four document types: PowerPoint, Excel, Word and PDF. A Skill is a package of instructions and resources that Claude uses when relevant, and these ready-made ones are available on claude.ai, on the Claude API and on some cloud platforms.